Enterprise Frontier Safeguards on Amazon Bedrock must not share a bucket with EFS customer-owned storage on Claude Platform. The Amazon S3 bucket that you create for customer-owned storage (in beta) holds a Claude workspace's Sealed Safety Data in your own AWS account. If your organization also runs EFS on Amazon Bedrock, give that setup a different bucket.